Claude Opus is the default model on the Pro, Max, Ultra and Team plans. Anthropic recommends it as the starting point for most coding and knowledge work. From Opus, a user moves up or down to another model based on the scope and complexity of the work and on how much cost and speed matter to them. Some plans and organizations start people on Sonnet instead, so Opus is not the default for everyone.